**The "Assign a model to your seat tier" check in Claude for Government**

**Assign a model to your seat tier** is a check on the Claude for Government Readiness page. When unfinished, it means no seat tier in the organization both allows a usable model and has usage limits high enough for one request. Nobody can send a message in that state, regardless of credits or seats. The organization owner clears it on the Seat tiers page by adding a model or raising the tier's limits. For a tier the owner can't edit, Anthropic clears it.